Agent tool calls in a self-hosted Claude Managed Agents environment run on your infrastructure, and an `ANTHROPIC_API_KEY` set on the worker host would expose an organization-scoped credential to them. For that reason, checking queue statistics and stopping work items should happen from outside the worker host. These operations belong to the control plane, so they take `x-api-key` in place of the environment key and carry the `managed-agents-2026-04-01` beta header. In the SDK they are `client.beta.environments.work.stats` and `client.beta.environments.work.stop`.